Test case generation is an Anthropic Console feature, announced by Anthropic on July 9, 2024, in which Claude generates input variables for a prompt. An input variable is the content supplied to the prompt for a given run, such as an inbound customer support message. With that input in place, the user runs the prompt and sees Claude's response. Users who prefer to supply their own inputs can enter test cases manually instead.